**Q: I assumed that once context editing clears a tool result, whatever it said is lost to Claude for good. Am I wrong?**

Partly. Context editing (beta on the Claude API) does remove the old result from what Claude receives, but the details can survive elsewhere. With the memory tool enabled, Claude can write them to memory files beforehand and look them up after the results are cleared.

The pairing fits a long workflow that would exceed the context window while Claude still needs information from earlier results. During edits across many files, for instance, Claude can maintain a summary of the changes it has finished.

It depends on Claude saving in time. On Claude Opus 5.6 and Claude Sonnet 5.6 the API sends no warning as clearing approaches, so test that.